Nadia manages a property rental office and pays for Claude's Max plan. She is often away from her desk, and she wants to know whether the tasks she hands off on her laptop could be reached from her phone or a browser. Anthropic answered this on July 7, 2026, when it announced that Claude Cowork, the product where a user hands Claude a task to carry out, was coming to mobile and web so that sessions and files follow the user on any device. The release was a beta, set to roll out over the several weeks after the announcement. Max users were first in line, and Anthropic said more plans would follow. As a Max subscriber, Nadia belonged to the starting group, though the staged rollout meant access could arrive during those weeks.